`requestDisplayMode` in the MCP Apps SDK rejects when an MCP App view, one rendered instance of the app's UI in Claude, passes it a value that the SDK doesn't define. No `mode` comes back, and the promise fails with an invalid params error. The SDK defines `inline`, `fullscreen`, and `pip`, so a value such as `sidebar` triggers the error. In this JavaScript, `app` is the view's connected `App` instance:

```js
try {
  await app.requestDisplayMode({ mode: "sidebar" });
} catch (error) {
  console.log(error); // invalid params error
}
```